A headline slot that fits only so many characters can't rely on the schema alone when the headline comes from the Claude API. The response may follow the schema's structure and still carry a longer string, because structured outputs do not enforce string lengths. Some nonstandard keywords are skipped in the same way. These are known as unenforced values, and checking them falls to the developer's code. Routing the headline through a tool input under strict tool use (`strict: true`) changes nothing, since strict tool inputs and JSON outputs (`output_config.format`) behave alike here.